Someone porting a garden-planning assistant from shell scripts to the Anthropic CLI (`ant`) starts hunting for the place to paste the special header that the old scripts sent on every agent request. In most cases there is nothing to paste. The CLI groups beta resources under a `beta:` prefix: agents, sessions, environments, deployments, vaults and memory stores. A command on one of them sends the right `anthropic-beta` header automatically.

```sh
ant beta:agents retrieve --agent-id agent_01...
```

This command fetches the agent with the correct header already attached, so the developer can drop the hard-coded header values from the ported scripts. The one reason to supply the header by hand is to override the CLI's choice, which is done with `--beta <header>`.